**The `external-event` subkind (TypeScript Agent SDK)**

`external-event` is one of the `subkind` values on a `task-notification` origin, the provenance field on a message that Claude Code delivers without a fresh user prompt. In the TypeScript Agent SDK it marks a notification that reports an event outside the session, and such a notification can quote a third party. The value requires Claude Code v2.1.330 or later. Pull request (PR) activity can arrive with it, but PR activity can also arrive with no `subkind` at all.

```typescript
origin: { kind: "task-notification", subkind: "external-event" }
```